**Which tool configs do I have to touch going from Claude Fable 5.1 to Claude Fable 5.2? Short version please.**

Two can need edits: computer use and the advisor tool.

- **Computer use:** replace the earlier `computer_20251124` tool with the toolset `computer_toolset_20260801`. Amazon Bedrock is exempt. On every other platform, Claude Fable 5.2 returns a 400 error for the old tool.
- **Advisor tool:** this pairs an executor model with an advisor model. If Claude Fable 5.2 is the executor, the advisor's `model` must be `claude-fable-5-2` or `claude-mythos-5-2`. The second is Claude Mythos 5.2, open only to organizations verified through Anthropic's verification programs.

Tools are only part of the upgrade. History editing, model switches and an eval rerun also need checking.